A fitness studio's web developer wants to show class collections from Zoom on the members' site, and later let instructors build and rearrange those collections. The classic OAuth scopes reference in the Zoom plugin for Claude, found in Anthropic's knowledge-work-plugins repository, splits playlist access into two kinds of scope, a scope being a named permission an app requests. For display, `video_mgmt_playlists:read` and `video_mgmt_playlists:read:admin` ("View playlists") cover List playlists and List playlist videos. For editing, `video_mgmt_playlists:write` and `video_mgmt_playlists:write:admin` ("Manage playlists") cover Create a playlist, Update playlist, Delete playlist, Add playlist videos and Delete playlist videos. The first version of the site matches a read scope. When the instructor tools arrive, the developer adds a write scope for the create, update, delete and add calls.